An insurance company processes a queue of claims with the Claude API. Each claim is its own short conversation, and all of them start with the same long system prompt of handling rules. The developer turned on automatic prompt caching and expected the shared rules to become cheap across the whole queue.

Automatic caching only amortizes cost within one conversation. When many independent conversations share a static prefix, the right tool is an explicit breakpoint: a `cache_control` marker that the developer places at the end of the content that stays the same. Here it belongs on the static system prefix holding the handling rules. In the worked example in Anthropic's cookbook, one explicit breakpoint on the static system prefix roughly halved cost per task across a queue of independent tasks. Explicit breakpoints are also the choice when the layers of a prefix change at different rates.